People who want to create custom apparel, merch or streetwear while working in Claude can do so through a plugin in the Claude marketplace. That plugin is Fourthwall, whose tagline reads "Make custom merch & streetwear". It connects Claude to Fourthwall so that these goods are made directly from within Claude, according to the plugin's own marketplace description.